`subjectAltName` is the extension that names the hosts on the proxy's server certificate in the MCP tunnels quickstart (Claude Platform, research preview). It lists the tunnel domain and the wildcard under it. The line lives in `data/tls.ext` together with two other extensions, written on macOS or Linux after `TUNNEL_DOMAIN` has been exported:

```bash
cat > data/tls.ext <<EOF
subjectAltName = DNS:${TUNNEL_DOMAIN},DNS:*.${TUNNEL_DOMAIN}
authorityKeyIdentifier = keyid,issuer
extendedKeyUsage = serverAuth
EOF
```